The Day AI Connector for Claude offers four search and lookup tools: `keyword_search`, `search_related_objects`, `read_object_history` and `web_search`. Day AI is, by its Claude marketplace listing, an AI-Native CRM (customer relationship management system) that stores data from emails, chats and meetings in a format optimized for large language models. The four tools are part of the set that Claude receives when the Connector is added.